**12 bits per pixel instead of 24**

Twelve bits per pixel, against 24 for RGB, is the efficiency figure that the Zoom plugin's Linux Video SDK guide (in Anthropic's knowledge-work-plugins repository) cites for Zoom's raw video format. The guide adds that people's eyes notice brightness more than color, and that codecs such as H.264, VP8 and VP9 already use the same format as a standard. The format that all three points describe is YUV420, in which the Zoom Video SDK delivers raw frames.